A developer who maintains a code-hosting connector drafts a test question he thinks is fair:

```xml
<qa_pair>
   <question>Find the pull request with title "Add authentication feature" and tell me who created it.</question>
   <answer>developer123</answer>
</qa_pair>
```

He wonders why a colleague calls it weak when the answer is correct and verifiable. The MCP Server Evaluation Guide in Anthropic's mcp-builder skill lists this question among its poor examples for evaluating an MCP server, the tool server a model uses to answer such questions. Because the exact title appears in the question, one straightforward keyword search finds the pull request. The model never has to explore deeply, understand the content, or synthesize and analyze anything. To fix it, he should drop the quoted title so the answer cannot be reached by matching a string.